**Q: My Claude Code workflow paused in the terminal because I hit a usage limit. I figured I'd just log in again under another login and it would carry on by itself. Won't it?**

No, not in Claude Code 2.1.327. That release changed a workflow paused at a usage limit in the terminal so that it stays paused after a login. The pause lasts until one of two things happens: the earlier login returns, or you type a prompt. If you have switched logins and want to end the pause, type a prompt, or go back to the login you were using earlier. The change as released describes workflows in the terminal.